Scrolling through hours of container output is how an engineer at a language school currently hunts for proof that Claude's test call to the lesson planner got through. A filtered command is quicker.

Each install of a Claude Enterprise MCP tunnel has an `mcp-proxy` container whose log includes `request completed` lines. Both commands below look back two minutes, so run them within 2 minutes of the test tool call.

On Helm:

```bash
kubectl -n mcp-tunnel logs -l app.kubernetes.io/component=gateway \
  -c mcp-proxy --prefix --tail=-1 --since=2m | grep "request completed"
```

On Docker Compose, from the install's deployment directory:

```bash
docker compose logs --since 2m mcp-proxy | grep "request completed"
```

With several clusters or hosts, use each install's own cluster context, name, and directory. An install with another name uses it in place of `mcp-tunnel`.